Every release, a QA tester clicks by hand through a four-step signup form in a Vue app, and he wishes Claude could look at the running page itself. The Claude Code Setup plugin's claude-automation-recommender skill points frontend projects like this to Playwright MCP, an MCP (Model Context Protocol) server for browser automation, testing and screenshots. According to the skill, Playwright MCP lets Claude interact with the running app, take screenshots, fill forms and verify UI behavior.

The skill recommends it in five cases: UI component testing in React, Vue or Angular apps; end-to-end (E2E) tests that validate user flows; visual regression testing through screenshot comparisons; debugging UI issues by seeing what the user sees; and form testing for multi-step workflows. The tester's signup form fits the first case and the last.